# Questions and answers: the reach of a Claude Code hook

**Can a command hook run a `/` command or call a tool?**
No. A command hook, which is a shell command that Claude Code runs on a lifecycle event, can trigger neither. It speaks to Claude Code through three channels only: stdout, stderr and the exit code. An HTTP hook replaces those channels with its response body.

**What happens to text that a hook returns in `additionalContext`?**
Claude Code injects it as a system reminder, and Claude reads that reminder as plain text.

**Can a hook change what a tool receives?**
Yes. A `PreToolUse` hook rewrites a tool's input by returning `updatedInput`.

**Can two hooks each adjust part of the same input?**
That arrangement is unreliable. Claude Code doesn't combine rewrites from multiple `PreToolUse` hooks, and which rewrite the tool ends up running with isn't guaranteed. Give each tool's input a single rewriting hook.

**Can a hook answer a permission question?**
The `PermissionRequest` event exists for that moment, firing when Claude Code is about to ask the user for permission.

**Why does that matter for `-p` runs?**
Consider a `-p` run that has no permission host and is outside `dontAsk` mode. Under those conditions, a call that would have prompted the user is denied unless something approves it. A `PermissionRequest` hook is one way to supply the approval.